Forced tool calls and prefills both conflict with thinking in the Claude API. Thinking is the reasoning that Claude does, apart from the answer, before it replies. A request that forces a tool call or includes a prefill has one of two outcomes: thinking is skipped, or the API returns an error.